Before any evaluation can run in the claude-cookbooks Retrieval Augmented Generation (RAG) example, the machine must have two things installed: node.js and npm. They are the prerequisites for Promptfoo, the tool that carries out the cookbook's evaluations. Installing Promptfoo through npm is possible, but Anthropic's instructions for this cookbook run it directly through npx, invoking it as `npx promptfoo@latest`.